There is a token on the clipboard and no field to paste it into. The developer of a veterinary clinic's appointment helper has listed the practice software's MCP server (an external tool server) in the agent's definition and is about to add an extra key for the login.

Claude Managed Agents keeps auth out of that definition. Each entry in the agent's `mcp_servers` array declares three things only:

```
{type, name, url}
```

The token belongs in a vault, the resource that holds credentials. Create the credential with `client.beta.vaults.credentials.create`, and attach the vault to each session via `vault_ids`. For OAuth, Anthropic auto-refreshes tokens using the stored refresh token.

Every MCP server on the agent needs a vault credential, so check the list before creating the session. A missing credential is otherwise discovered mid-run, where the session flails and gives up.